**Anatomy of a `thinking` block**

A `thinking` block is how the Claude Messages API returns Claude's pre-answer reasoning, and it appears ahead of the answer. Its `thinking` field carries either a summary or no text; the raw thinking is never there. Its `signature` field carries an encrypted copy of the full thinking, which Claude can pick up in a later turn.

```json
{
  "type": "thinking",
  "thinking": "",
  "signature": "EosnCkYICxIMMb3LzNrMu..."
}
```